Comparing a request such as "I need to check the weather" with tool definitions by meaning requires both to be vectors in the same space. The Claude Cookbook's "Tool search with embeddings" recipe (November 24, 2025, Python) achieves this by running the tool texts and the query through one SentenceTransformer model, `all-MiniLM-L6-v2`, held in `embedding_model`. The query side of this happens at the start of the function `search_tools(query, top_k=5)`.

```python
tool_embeddings = embedding_model.encode(tool_texts, convert_to_numpy=True)
query_embedding = embedding_model.encode(query, convert_to_numpy=True)
```